The final `fallback` block in a Claude API turn marks a boundary for replay. Ahead of it, the client leaves out `thinking`, `redacted_thinking`, client-side `tool_use` and unpaired `server_tool_use` blocks, beginning with the first time the turn is sent back. The `fallback` block itself stays in its original position. These omissions do not break the preserved-thinking prefix check, which tests for edits before a replayed thinking block. The Refusals and fallback page, under "Continuing the conversation", has the full list of blocks.